A marketing coordinator at a furniture brand is writing a house checklist for video prompts and needs to know which ones should get the wording that blocks background music and captions.

The QuickDesign skill, published in the anthropics/claude-plugins-community repository, sets a default with two conditions. A Seedance 2.0 reference-to-video (R2V) prompt gets the wording when it uses `--generate-audio` and also contains quoted speech. Every prompt that meets both conditions receives the same two short lines:

```
No music score. No subtitles or on-screen text.
```

The skill specifies this short form, not a longer version and not an enumeration of ambient sounds. Its reasoning is that Seedance R2V otherwise layers music under the voiceover and burns in hallucinated subtitles, while a listed set of ambient sounds gets treated as a script and makes the audio feel staged.